Code that tracks remaining request capacity on the beta Claude Tag API (Claude Enterprise organizations only) has to allow for responses with no budget information. Examples of refusals before the budget check are a wrong key, scope, or header; the `404` that every request gets when an organization lacks the API; and the access error for an organization not enabled for changes or under a restricted compliance configuration. Any response past the check, success or error, includes `anthropic-ratelimit-requests-limit`, `anthropic-ratelimit-requests-remaining`, and `anthropic-ratelimit-requests-reset` for that budget.